How short or long can an uploaded file live? A pub-quiz platform written in Java has two wishes: tonight's question sheet should last ten minutes, and the league handbook should last a full year.

Neither number fits the expiry setting of the Claude Files API. Its `expiresInSeconds` parameter, set at upload, takes a whole number of seconds from 3,600 (1 hour) to 7,776,000 (90 days), counted from the upload. Ten minutes is 600 seconds, below the minimum, so the question sheet gets at least an hour:

```java
FileMetadata sheet = client.files().upload(
    FileUploadParams.builder()
        .file(Paths.get("/path/to/questions.pdf"))
        .expiresInSeconds(3600L)
        .build());
```

A year is beyond the 90-day maximum, so the handbook is either uploaded with no expiry or given at most `7776000L`. Calling `client.files()` with no beta header needs Java SDK 2.56.0 or later. An expiry can't be changed afterwards and is not a guaranteed-deletion control.